Download lines are the text that the Claude API generates from download entries in `state_changes`, part of the `browser_state` block of the browser use tool (`browser_toolset_20260801`). Each entry becomes one line, in the order sent. The lines come after the application's own text and a blank line, and before any `Tab Context` footer (the API's tab summary). Every kind of member result carries them, including `zoom` and tab-management results such as `list_tabs`. A result with no `text` block receives them as a text block of its own.